**How do I tell "the agent is finished" from "the agent is waiting on me" in Claude Managed Agents?**

Look at `stop_reason.type` on the `session.status_idle` event. A value of `"requires_action"` means the turn isn't over; Anthropic's TypeScript reference custom tool loop treats any other value as finished and discards its pending tool calls:

```typescript
case "session.status_idle":
  done = event.stop_reason.type !== "requires_action";
  if (done) calls.clear();
  break;
case "session.status_running":
case "user.message":
case "user.define_outcome":
  done = false;
  break;
```

In this `switch (event.type)`, `calls` is the map of tool-call events and `done` is the flag that ends the loop. The flag isn't permanent. Any of the three events in the second group resets it to false, which keeps a finished earlier turn from ending the loop when newer work follows.